**How to log every tool call while running tools yourself in Go**

Custom logging is one reason to write a manual tool loop with the Claude Go SDK instead of using its beta tool runner. In a manual loop your code executes each tool and returns the output to the Messages API. The fragment below runs after a response `resp` has stopped with `anthropic.StopReasonToolUse`, and it serves one tool that adds two integers.

```go
toolResults := []anthropic.ContentBlockParamUnion{}
for _, block := range resp.Content {
    switch variant := block.AsAny().(type) {
    case anthropic.ToolUseBlock:
        raw := variant.JSON.Input.Raw()
        log.Printf("call %s input %s", block.ID, raw)

        var in struct {
            A int `json:"a"`
            B int `json:"b"`
        }
        if err := json.Unmarshal([]byte(raw), &in); err != nil {
            log.Fatal(err)
        }
        result := fmt.Sprintf("%d", in.A+in.B)
        log.Printf("call %s result %s", block.ID, result)

        toolResults = append(toolResults,
            anthropic.NewToolResultBlock(block.ID, result, false))
    }
}
if len(toolResults) == 0 {
    break
}
messages = append(messages, anthropic.NewUserMessage(toolResults...))
```

1. **Find the calls.** Blocks arrive as `ContentBlockUnion`, a flattened struct. The type switch on `block.AsAny()` picks out the `anthropic.ToolUseBlock` variants.
2. **Capture and decode the arguments.** `variant.JSON.Input.Raw()` gives the input as a raw JSON string, which can be logged directly and then unmarshalled into a struct with `json` tags. The field `block.Input` is a `json.RawMessage` and is not a parsed value.
3. **Label each answer.** `block.ID` is the `tool_use_id`. It goes first in `NewToolResultBlock`, followed by the content and the `isError` flag, and it also ties the two log lines together.
4. **Reply once.** Log inside the inner loop, but append to `messages` outside it. `NewUserMessage` is variadic, and all results for one assistant turn travel in a single user message.